**When the material arrives before the question**

A game-engine maintainer, Dmitri, is adding a chat panel to his code browser. A contributor picks a huge source file first and only afterwards decides what to ask. Dmitri wonders whether that ordering can make answers start sooner.

It can. Speculative prompt caching on the Claude API suits cases where the large context is available before the question is, because the app can warm the prompt cache with that context while the person is still writing. The Claude Cookbook example of May 15, 2025 has the same shape: it downloads SQLite's b-tree implementation, `btree.h` and `btree.c`, roughly 150k tokens, and later asks "What is the purpose of the BtShared structure?" Dmitri would send the selected file in a one-token request marked with `"cache_control": {"type": "ephemeral"}` when typing starts, then send the question.